**Coverage map: which check catches which change to an Access Transparency log**

On Claude Platform, organizations with Access Transparency get a beta transparency log whose checkpoints are signed commitments to all entries so far. This map pairs possible problems with the way Anthropic's verifier, `axt-verify`, surfaces them.

| Problem | How it is caught |
| --- | --- |
| Log shrank, or cannot prove it extends the saved checkpoint | Exit status `1`; output holds both checkpoints and the proof |
| Two signed checkpoints, same tree size, different root hashes | Exit status `1`; output holds both checkpoints |
| Checkpoint with the wrong origin, or lacking a valid signature from a key built into the release | Exit status `1` |
| Checkpoint that is not a well-formed signed note, such as a root hash that is not 32 bytes | Exit status `1` |
| `--from` file whose signature fails under the built-in ECDSA key | Exit status `1` |
| `--from` or `--from-trusted` file with another origin | Exit status `1` |
| Event listed late or out of order on the Activity Feed | Picked up by the overlap in `run` |
| Older event removed from or rewritten on the feed | Not re-checked by `run`; needs your kept exports |

The last two rows share a cause. Each `run` begins reading 7 days, measured by `created_at`, before the newest event that the previous run read. The feed's delivery time is 2 business days, so stragglers land inside a later window. `--overlap` changes the duration. Anything older is outside the window, so keep the events you export, re-export the range from the Activity Feed and compare the two sets.

Teams that need their own implementation in place of `axt-verify` should follow Anthropic's verification checklist, using a tlog-tiles library with support for ECDSA note keys.